Moving several features through development at the same time becomes possible for engineers who master orchestrating AI coding agents, and their judgment then covers more ground than implementing work individually allowed. Along with this, the value of an engineer's contributions in 2026 is expected to shift toward system architecture design, agent coordination, quality evaluation and strategic problem decomposition. Both points are Anthropic's, set out as forecasts in its 2026 Agentic Coding Trends Report.